**Our Claude-powered app writes to the database and sends emails. How should an eval runner call it a few hundred times without making a mess?**

Pick the option closest to production that is still safe to run N times in a row. There are three. You can call the app's real entry point directly. You can hit the real production API or endpoint with test or mock user IDs, which keeps the real code path while attributing activity to a test account, so it's isolated and easy to clean up. Or you can call a thin test-mode wrapper around the entry point that mocks only the dependencies touching production, such as DB writes, outbound emails and external side effects, and leaves everything else real. With live emails involved, the wrapper is the likely fit.